**Q: I've heard Claude's underlying model is "just a next-word predictor." If so, why was any training needed beyond that?**

The description fits the first stage, called pretraining, in which a language model is initially trained on a large unlabeled corpus of text. Autoregressive models, including Claude's underlying model, are pretrained to predict the next word given the previous text in the document. A model at that point is not inherently good at answering questions or following instructions, and getting the behavior you want from it often takes deep skill in prompt engineering. Two later steps refine it: fine-tuning, which is further training on additional data, and RLHF (reinforcement learning from human feedback). They make the model more useful for a wide range of tasks.